Priya maintains an internal dashboard that pulls listings of Model Context Protocol (MCP) servers every night, and she has been treating the stored results as permanent. One morning her import script fails, and she wonders how stable the upstream data is meant to be.

Her data comes from the official MCP Registry at `registry.modelcontextprotocol.io`, which is currently in preview. Until it reaches general availability, breaking changes can happen and the data may be reset. Priya should therefore build her importer so that it tolerates change and can rebuild its copy from scratch, instead of assuming that yesterday's records or behavior will still hold. If the failure looks like a problem in the registry itself, the place to report it is the GitHub issue tracker at https://github.com/modelcontextprotocol/registry/issues.